`skip_auth` is an argument of `AnthropicGoogleCloud`, the Anthropic Python SDK client for Claude Models on Google Cloud (Anthropic managed). It is meant for pre-authenticated proxies: with `skip_auth=True`, the client skips attaching a token to its requests. There is no environment variable for it. It is mutually exclusive with the credential arguments, so it cannot be combined with `token_provider` or `credentials`.